**Checklist: four things to settle before creating an Enterprise Admin API key**

An Enterprise Admin API key lets a program manage or report on a Claude Enterprise organization. What it can do is set by its scopes, the named permissions selected at creation. Go through this list before opening claude.ai.

1. **Write down every scope that the program needs.** The selection is final in one direction: once the key exists, no further scope can be added to it. Review all of the program's calls first, so that the list is complete.

2. **Confirm that the person creating the key holds the right role.** Two roles qualify. The primary owner may choose from all scopes. An organization owner is limited to Compliance API scopes, and only on a key for the organization that they own. A list that contains `read:analytics` therefore goes to the primary owner.

3. **Switch on whatever the scopes depend on.** Compliance API scopes require the Compliance API to be enabled beforehand. The `read:analytics` scope requires access to the Claude Enterprise Analytics API beforehand. A key that combines both kinds of scope needs both steps done.

4. **Recognize the name that others may use for the key.** A request for a "Compliance Access Key" means an Enterprise Admin API key whose scopes are all Compliance API scopes. A request for an "Analytics API key" means one whose single scope is `read:analytics`. Neither is a separate type of credential, so items 1 to 3 apply to both.